**Why every apply is held after passing a custom config**

When all applies are held on the commerce-agents merchant-mcp-server and a notice appeared at startup, check the config handed to `build_server`. On this path, approval is already supplied by the Managed Agents platform, which shows its `always_ask` prompt for `apply_change`. The server's `default_config` accounts for that, but a config you pass yourself is taken as given. The fix in anthropics/commerce-agents is to set `require_host_approval=False` in your own config too.